The `with client.beta.sessions.events.stream(session.id) as stream:` block is the frame for streaming a Claude Managed Agents session (beta) with the Python SDK. Inside it, `events.send` delivers a `user.message`, and a loop prints each `text` block of every `agent.message`. The loop breaks on `session.status_idle` or `session.error`. Here `client` is the SDK client and `session` is an existing session.

```python
with client.beta.sessions.events.stream(session.id) as stream:
    client.beta.sessions.events.send(
        session.id,
        events=[
            {
                "type": "user.message",
                "content": [{"type": "text", "text": "List the modules in this repo"}],
            },
        ],
    )

    for event in stream:
        match event.type:
            case "agent.message":
                for block in event.content:
                    if block.type == "text":
                        print(block.text, end="")
            case "session.status_idle" | "session.error":
                break
```